**The `bedrock-mantle` check gave me an `allowed_modes` list for our Claude model. What am I looking for in it?**

Look for `none`. When you prepare an AWS account to offer zero data retention (ZDR) to end customers on Amazon Bedrock, you run the request that AWS's data retention guide calls "Check a model's effective mode and allowed modes" for each model you use. It exists only on `bedrock-mantle`. A list containing `none` means the account can use that model with ZDR. A list without it means you leave the account's retention mode as it is and contact your Anthropic account team.

Accounts or projects that serve Claude Fable are an exception: don't change their mode, because `none` can block Claude Fable, and go to the account team.